**What to keep out of a traced conversation ID**

Personal data and secrets do not belong in the ID that groups Anthropic SDK calls into a conversation. Staying in the default `metadata_only` content mode does not hold that value back, because the SDK exports it there just as it does in `content` mode, where prompts and responses are recorded. The value in question is the OpenTelemetry option `conversation_id`, which the SDK writes to `gen_ai.conversation.id`.